Marcus has just installed a regulation-watching plugin on his second week as regulatory counsel at an insurer, and it knows nothing yet about his agencies, his company's policies or what his team treats as important.

The first run of the `regulatory-legal` plugin, from Anthropic's claude-for-legal repository, is a setup interview called the cold-start:

```
/regulatory-legal:cold-start-interview
```

It asks which regulators he watches, connects his policy document folder and learns what "material" means to him. From his answers it builds a watchlist and indexes the policy library.

Those results feed the rest of the plugin. Policy diffs compare regulatory changes against the indexed policies, and the scheduled `reg-change-monitor` agent filters feeds by the materiality threshold learned in this interview. The configuration survives plugin updates, so Marcus only has to run setup once.